Camille is writing the server code that receives incoming requests for her property company's Zoom chat bot. She wants her code to check the signature on those requests and needs to know which value to check it with.

The value is the webhook Secret Token, a credential used only with the Zoom Chatbot API. The Team Chat setup guide in the Zoom plugin, in Anthropic's knowledge-work-plugins repository, states that this token is used to verify webhook signatures.

To find it, Camille opens her app and navigates to **Features** → **Team Chat Subscriptions** → **Secret Token**. The guide's `.env` file for a chatbot stores it under this variable:

```bash
ZOOM_VERIFICATION_TOKEN=your_webhook_secret_token
```

An app that uses only the user-level Team Chat API does not require this token.